`enforcement_status` is Anthropic's enforcement status for a Claude API user profile, set by the first of these rules that applies. It is `banned` while any open action is a `ban`. It is `pending` while a restriction that an identity check can clear is open, the end user has submitted that check, Anthropic's review has not ended, and no open action has the `reason` `account_compromise`. It is `restricted` while any action is open, and `unrestricted` while none is. The field is absent under the `user-profiles-2026-09-04` and earlier beta headers.